**`client.beta.agents`** is the beta namespace where the Anthropic TypeScript SDK manages agents. `create` (POST /v1/agents), `retrieve` (GET /v1/agents/{agent_id}) and `update` (POST /v1/agents/{agent_id}) each return a `BetaManagedAgentsAgent`. `list` calls GET /v1/agents and returns `BetaManagedAgentsAgentsPageCursor`. An agent ID is the first argument to `retrieve` and `update`, while `create` and `list` take only parameters.

```ts
client.beta.agents.create({ ...params })
client.beta.agents.retrieve(agentID, { ...params })
client.beta.agents.update(agentID, { ...params })
client.beta.agents.list({ ...params })
```